**I updated the proxy variables in our Claude Code managed settings an hour ago. A developer opened a new Code tab session in Claude Desktop and still gets the old behavior. Shouldn't a new session be enough?**

A new session is only the second half of the procedure. After you change proxy variables such as `HTTPS_PROXY`, `HTTP_PROXY`, or `NO_PROXY` in the `env` block of Claude Code's managed settings, each developer has to do two things in order:

1. Quit Claude Desktop and open it again.
2. Start a new local session.

Ask your developer to restart the app first. Setting these variables for local sessions also depends on Claude Desktop v1.44121.0 or later, so check the version if the restart doesn't help.